**What is the Elfcare plugin for Claude, and can it change my health records?**

Elfcare is a plugin listed in the Claude marketplace, at claude.com/marketplace/plugins/elfcare, under the description "Explore your Elfcare test results." You connect your Elfcare account, and from then on you can ask Claude questions about your published health results.

It cannot change your records. The listing states that access is read-only, so Claude can look at your results through the plugin but cannot edit them. Access also requires your consent. The marketplace page has an "Add to Claude" link for adding the plugin.